Priya is writing a small client library for her team's agent tooling, and before she stubs out methods she wants to know how many operations exist for the things attached to a running session. She needs a complete list so that her wrapper class covers everything.

The beta Sessions Resources API in the Claude API has five endpoints, all under `/v1/sessions/{session_id}/resources`. They add a resource, list resources, get one resource, update one resource and delete one resource. A session resource is a GitHub repository, a file or a memory store belonging to a Managed Agents session.

```
POST   /v1/sessions/{session_id}/resources
GET    /v1/sessions/{session_id}/resources
GET    /v1/sessions/{session_id}/resources/{resource_id}
POST   /v1/sessions/{session_id}/resources/{resource_id}
DELETE /v1/sessions/{session_id}/resources/{resource_id}
```

Priya therefore needs five methods. The first two take only a session ID in the path, and the other three also take a resource ID.